**Q: Keyword tools in the Quartr plugin for Claude: which ones exist?**

Three are listed on Quartr's page in the Claude marketplace: `list_keywords`, `create_keyword` and `update_keyword`. Going by their names, they cover listing keywords, creating one and updating one. No tool for deleting a keyword appears in the list, which differs from the watchlist tools, where `delete_watchlist` is included. The keyword tools are the last three entries in the list of tools for Quartr, a plugin described there as financial data and AI infrastructure for company research.